**Q: Once my Zoom Probe SDK diagnostics finish, I'm supposed to release the media stream myself, right?**

Right. The Diagnostic Page Pattern example, in the probe-sdk skill of the Zoom plugin in Anthropic's knowledge-work-plugins repository, states it in its notes: "Always release media streams when diagnostics are complete."

The example supplies a helper for the job, using the same `prober` object (a `Prober` instance from `@zoom/probesdk`) that ran the checks:

```javascript
export function cleanupStream(stream) {
  prober.releaseMediaStream(stream);
  prober.cleanup();
}
```

The helper makes two calls in sequence. It first passes the stream to `prober.releaseMediaStream(stream)` and then calls `prober.cleanup()` with no arguments. It is exported separately from `runDeviceChecks(videoCanvas)`, the function that performs the device checks, and `runDeviceChecks` does not call it.